A developer at a mobile game studio wants an agent to write a weekly balance review. Her plan is to attach the game's code repository and an uploaded spreadsheet of match statistics, then have the studio's self-hosted Claude Managed Agents server run the job every Monday.

A scheduled deployment, which runs an agent at set times, handles the timing. She points her client at the studio's server and then creates the scheduled deployment the same way as on the hosted service.

The attachments are where the plan has to change. For scheduled deployments, a self-hosted server accepts only user messages as initial events and only memory stores as resources. Neither a repository nor an uploaded file can be used. What she can supply is a user message that opens each run with the instructions for the review, and a memory store as the resource.